**Avoiding a raw cluster dump of call themes**

A theme analysis of call transcripts can end up as a spreadsheet or an unranked list in which single mentions crowd out the main findings. In Claude Cowork, the prompt prevents both. Stating that the output is for product and marketing yields a brief opening on what they can act on, and requesting one page makes frequency decide the order. Both appear in "Write the one-page themes brief to the folder for product and marketing."